A data scientist at a subscription business submits his idea with the line "we took gradient boosting and applied it to predicting customer churn." That sentence is the example that the ip-legal invention-intake skill, in Anthropic's claude-for-legal repository, gives for a novelty red flag (🔴): applying a known technique to a new domain. The skill lists three more. One is the framing "It's like [existing product] but for [X]," which it calls Uber-for-dog-walking framing. Another is the disclosure itself saying that competitors do something similar, which puts novelty in question. The last is a feature of an existing public product with minor tuning. Claude looks for these in the disclosure's own wording, since this screen catches self-evident problems and a full novelty analysis requires a prior-art search.